Marisol runs a small catering business and spends her week in Google files: menus in documents, food costs in spreadsheets, pitch decks for wedding clients. She pays for a Claude plan and wonders whether she can get Claude's help without leaving those files.

She can try the Claude for Google Workspace add-on. Anthropic announced on October 6, 2026 that this add-on, which lets Claude work inside Google Docs, Sheets, and Slides, was in public beta on all paid plans. Those three apps cover her menus, her cost tables and her decks. Two conditions came with the announcement. The add-on was offered on paid plans, and Marisol's plan meets that requirement. It was also labeled a beta, so she would be using a public beta release. Once she has it, Claude opens in a sidebar next to whichever doc, sheet, or deck she is working on.